Life scientists with no AI experience have a Claude Academy course aimed directly at them. It makes no difference whether their daily work is bench, computational or clinical research, since all three groups are the intended audience, and prior familiarity with AI is not required. The course that serves these working scientists is AI Fluency for Scientists, currently offered as a beta.